**What "Respond in all channels" means in the Claude Tag settings**

An admin who opens the organization-wide **Slack** page in the Claude Tag settings sees a switch reading either **Respond in all channels** or **Respond in channels**. That switch turns Claude on or off at the organization level. It is the same control that is otherwise named Enable Claude Tag, which determines whether Claude is active in a given scope such as one channel or workspace.